The `id` of a Messages API response (`msg_...`) lets you trace a message in a Safety Case to its sender under Enterprise Frontier Safeguards (beta). Anthropic recommends logging that `id` together with your own user ID. Starting early often makes sense, because your logs cover only requests made from then on. Setting `metadata.user_id` to an opaque ID is another option, and the value comes back in the Transcript. Transcripts expire, so save the ones you need.